**`Betas` in Go: plain strings or typed values? I'm enabling context management for Claude.**

String literals work. In the Anthropic Go SDK, the `Betas` field of `BetaMessageNewParams` has the type `[]anthropic.AnthropicBeta`, and you can write the beta name directly inside that slice. For context editing, the SDK also defines the typed constant `anthropic.AnthropicBetaContextManagement2025_06_27`, so these two lines request the same beta:

```go
Betas: []anthropic.AnthropicBeta{"context-management-2025-06-27"},
Betas: []anthropic.AnthropicBeta{anthropic.AnthropicBetaContextManagement2025_06_27},
```

That beta covers the edits that clear old tool results or thinking. Compaction uses a different one, which you can write as a literal:

```go
Betas: []anthropic.AnthropicBeta{"compact-2026-01-12"},
```

Pass the params to `client.Beta.Messages.New`.